A financial analyst named Oduya has been defining his spreadsheet-modeling agent with `"model": "claude-opus-5-5"`. He now wants to control how hard the model works and at what speed, and a bare model name leaves no room for those choices.

The Create Agent endpoint (`POST /v1/agents`, in the Claude API's Managed Agents beta) accepts two forms for `model`. One is a plain model string. The other is a model configuration object, which holds the model ID along with extra settings:

```json
{
  "model": {
    "id": "claude-opus-5-5",
    "effort": "high",
    "speed": "standard"
  },
  "name": "Forecast Builder"
}
```

The model name moves into `id`, and `effort` and `speed` sit beside it in the same object. His request still needs the `anthropic-beta: managed-agents-2026-04-01` header, since the endpoint is in beta.